**Questions and answers about editing a Claude Tag Bundle**

These answers concern the Bundle endpoints of the beta Organization API. A Bundle is a Claude Tag object with a name, a description, instructions and a set of grants.

**Why does Get Bundle show no Plugins or repositories?**
`GET /v1/organizations/claude_tag/bundles/{bundle_id}` returns the Bundle without its grants. Get Bundle Plugins, Get Bundle Repositories, List Bundle Credentials and List Bundle Domains return those, and the credentials come without any secret.

**Must an edit resend every field?**
No. Update Bundle is a partial update of the name, description or instructions, and an omitted field keeps its value.

**How is a description removed?**
Null or an empty string clears `description`, and the same holds for `instructions`. This request clears the description and leaves the other fields alone:

```
POST /v1/organizations/claude_tag/bundles/{bundle_id}

{"description": null}
```

**Why is a running session still using the old instructions?**
Each running session keeps the instructions that it started with. Sessions that begin after the update use the new ones.

**Does a repository update remove access that a read does not show?**
Update Bundle Repositories (`POST /v1/organizations/claude_tag/bundles/{bundle_id}/repositories`), which replaces the lists of GitHub repositories that Claude can write to or only read, leaves such access as it is. The exception is an update that adds `owner/*`. That addition removes access to a repository in the same GitHub organization that Claude's GitHub App no longer reaches.